**Q: I'm new to agents and poking around Anthropic's claude-cookbooks repo. Which patterns does the agents cookbook treat as the basic ones?**

There are three: Prompt Chaining, Routing and Multi-LLM Parallelization. The Building Effective Agents Cookbook, kept in `patterns/agents` of `anthropics/claude-cookbooks`, lists these under the heading Basic Building Blocks. That heading is one of the cookbook's two categories of agent workflow, the other being Advanced Workflows. The cookbook supplies minimal example implementations of workflows from the "Building Effective Agents" post by Erik Schluntz and Barry Zhang, and its list of notebooks opens with one titled Basic Workflows, in the file `basic_workflows.ipynb`.